# Working with Claude Code cloud sessions without watching them

A cloud session runs Claude Code on cloud infrastructure, Anthropic-managed by default. It is offered on Pro, Max, Ultra, and Team plans, and to Enterprise users with a seat that includes Claude Code. Several features let a person hand over work and step away.

Starting takes little preparation. Someone who has no cloud environment, the configuration that sets network access, environment variables, and the setup script, gets a default one created automatically. The exception is an organization that has turned off personal environments, where the user picks an organization-shared or self-hosted environment.

Standing guidance goes in CLAUDE.md. That file holds persistent instructions and context for Claude, and it loads at the start of every session.

The browser tab doesn't keep the session alive. A user who closes the tab or navigates elsewhere leaves the session running in the background until Claude finishes the current task, after which it idles. To tidy the list of sessions, the sidebar offers two actions: archiving a session, which hides it from the list, and deleting it.

Progress can be followed from a phone. The Claude mobile app, available for iOS and Android, lets a user monitor sessions. Typing `/mobile` in the Claude Code CLI displays a QR code for claude.ai/mobile, and that address opens the right app store for the phone.

For work that shouldn't wait for someone to submit it, cloud scheduled tasks automate it. They can run on a schedule, through an API call, or in response to GitHub events.